**Labeling a session for usage reports**

Grace consults inside a large company and keeps a spreadsheet noting which Claude Code sessions belong to which project. Her admin has defined tags, so `/tags` can label the session's usage reports directly. She may choose up to five of the admin's tags. Running `/tags` alone presents a list to pick from, and the full form is `/tags [tag=value ...|clear]`.

Several conditions apply. The command is available on Enterprise plans, depending on the organization's data and compliance setup, and it is not available in cloud sessions. It needs Claude Code v2.1.345 or later, a claude.ai sign-in and feature-flag fetching. There must also be a tag with predefined values that is set to **Optional** or **Required** for **Chats and sessions**.